**I clicked "Yes, install" but Claude shows no diagnostics yet**

*Accepted the LSP plugin recommendation in Claude Code. It printed `restart to apply`. Is it installed for just this project, and what now?*

It's installed for your user account; that is what **Yes, install** does in the **LSP plugin recommendation** dialog. The message `restart to apply` means the language server isn't loaded yet, so start a new Claude Code session to load it.

The dialog installs a code intelligence plugin, which connects Claude Code to a language server binary already on your `PATH`. Once the plugin is loaded, the server starts the first time Claude edits a file with one of the plugin's extensions, and Claude then receives the errors and warnings the server reports.